**Q: I heard Claude Fable 5.1 was shut off once 5.2 shipped. We still have jobs pinned to it. True?**

That's mistaken. Claude Fable 5.1 is now the previous Fable, but the Claude API still serves it, and you select it with the ID `claude-fable-5-1`. It has a 1M-token context window by default and 128K max output.

Its prices per million tokens (MTok) are $10 input and $50 output, with batch at $5 and $25. Cache reads on this model cost $0.25/MTok, or 0.025x the input rate. Your pinned jobs can keep using it. For new work, prefer `claude-fable-5-2`, which is the current Fable and costs less at $8 input and $40 output per MTok.